Personal connectors in Claude Tag, Anthropic's beta product for adding Claude to Slack channels, cover whatever a user has connected to their own Claude account. Anthropic's examples are the user's calendar, their drive, their assigned accounts on the CRM and their staging deploys. Claude can access any of these for a request which that user makes in a channel. Anthropic announced the capability on September 24, 2026.